The recurrence search in `ncr-writeup`, a skill of Anthropic's Claude for Manufacturing plugin, covers prior nonconformance reports (NCRs) and closed corrective and preventive actions (CAPAs) in the plant's quality document library. It runs four ways. Same part number shows whether this part has done this before. Same defect on any part finds a process problem under a different part number. Same process, operation or cell finds a machine or setup that keeps producing the defect. Same supplier or material lot gives the signal that routes into the plugin's Chain 5.